**Free location of the first break, paid count of the losses**

A team with recorded Claude Opus 5.5 conversations wants two answers: where replayed thinking first stops matching its history, and how many blocks are lost. The first answer is available free and without sampling, since a 400 marks each failing request. The second depends on `input_transformations`, the response field that lists affected blocks, and that calls for a paid `/v1/messages` replay. The free route is the Claude API's token-counting endpoint, `/v1/messages/count_tokens`, used with `prefix_mismatch_behavior` "error"; it omits that field.